Attacking a single hard mathematics problem over hours, with dozens of worker runs, is the job of a round-based skill for Claude Code. Independent workers receive a handful of self-contained questions from a judge, who tracks in a ledger which claims are proved, which are refuted and which remain open. The cycle stops once the judge reaches a conclusion or no rounds are left. The skill is named `siege`, and it ships in the math-proof plugin of the anthropics/claude-plugins-official repository on GitHub.